**Some of our machines don't have a working OS account broker, so broker sign-in to Claude Desktop fails there. Is there a way to drop back to the browser?**

There is, in third-party (3P) deployments. Claude Desktop v19.28495.1 (2026-12-15) added `browserFallback` to both `inferenceIdpOidc` and `inferenceGatewayOidc`, for the `broker` sign-in flow. When `browserFallback` is `true`, sign-in continues in the browser if the operating system's account broker is missing or fails.

Prepare two things. Register the redirect URIs of both flows, broker and browser, before you set the value. Also leave `resource` unset.